A performance marketer at a subscription app is tired of rebuilding ads every time the current batch stops working. He would like the tool to keep going by itself, without waiting for him to open a new session and ask again.

Runway has said this is its next step for Runway Agent, the agent that uses Claude to plan and produce video, images and audio from a brief. According to Anthropic's case study on Runway, the company plans to let the agent carry jobs forward on its own, and the first case will be ads that refresh on a schedule. Ads became one of the biggest uses of Runway Agent, and they wear out quickly, so brands need more new ones to test than most teams can produce. This is a plan Runway has described, so the marketer should treat scheduled refresh as upcoming.